A channel that sits under another Slack workspace is described by two of Slack's own identifiers. One is for the workspace containing the channel and has a `T` prefix (`T0123ABCD`, for example); the other is for the channel and has a `C` or `G` prefix (`C0456EFGH`, for example). The Anthropic Terraform provider returns them as the Strings `workspace_id` and `channel_id` in a `slack` block. In the `anthropic_beta_claude_tag_slack_workspace` data source, that block belongs to the `slack_grid_channel` level of both `sources.enabled` and `sources.environment_id`.

```text
sources.environment_id.slack_grid_channel.slack.workspace_id
sources.environment_id.slack_grid_channel.slack.channel_id
```